**Which Claude models can read images?**

*I assumed image understanding was an Opus-only thing. Can I use a Sonnet or Haiku model?*

Yes, Claude's vision feature for analyzing images extends beyond Opus. These model IDs support it:

- Fable: `claude-fable-5-2`, `claude-fable-5-1`, `claude-fable-5`
- Mythos: `claude-mythos-5-2`, `claude-mythos-5-1`, `claude-mythos-5`, `claude-mythos-preview`
- Opus: `claude-opus-5-6`, `claude-opus-5-5`, `claude-opus-5`, `claude-opus-4-8`, `claude-opus-4-7`, `claude-opus-4-6`, `claude-opus-4-5-20251101`
- Sonnet: `claude-sonnet-5-6`, `claude-sonnet-5-5`, `claude-sonnet-5`, `claude-sonnet-4-6`
- Haiku: `claude-haiku-5-5`, `claude-haiku-4-5-20251001`

Put one of these IDs in the `model` parameter of your Messages API request, and include the picture as an `image` content block in a user message.